# Questions and Answers: A Dual Registrant's Client Message

These answers draw on the SEC compliance checklist in Anthropic's Claude for Financial Advisors plugin, a reference for its compliance skill that captures the rules as of July 2026. A dual registrant is a firm that is both a registered investment adviser and a broker-dealer.

*Which broker-dealer rules does the checklist add?*
It adds two. Reg BI governs recommendations made to retail customers in a broker-dealer capacity; the checklist lists its Disclosure, Care, Conflict of Interest and Compliance obligations and checks that Form CRS was delivered. FINRA Rule 2210 requires that retail communications be fair and balanced and free of exaggerated, unwarranted or misleading claims, and it sets principal approval and filing requirements for certain categories.

*Is "we only charge X" acceptable?*
It is flagged when other costs exist, because the statement then leaves out material fee components.

*What about "this is tax-free"?*
Tax or legal conclusions presented as certainties, with no qualifiers or scope, are flagged for rework.

*Can a message press for a quick decision?*
Urgency and pressure tactics are red flags. The checklist's example is "act now before it's too late."

*How are findings graded?*
The rubric has three levels. A Fail breaks a general prohibition or a specific rule requirement as written and has to be corrected before the message goes out. A Flag marks a likely problem, or one that depends on context the review lacks, where a disclosure, qualifier or rewording may resolve it, and the fix is shown. A Note marks content that is acceptable as written but has a best-practice improvement available.